**I'm learning the Claude API from a Python script a friend wrote for Claude Fable 5.1. How do I point it at the newer Fable model?**

Look for the model ID, the string that tells the API which model to use. Claude Fable 5.2's ID on the Claude API is `claude-fable-5-2`, and it goes where `claude-fable-5-1` is now:

```python
model = "claude-fable-5-1"  # Before
model = "claude-fable-5-2"  # After
```

Keep only the second line. Amazon Bedrock is different, since it uses an inference profile ID such as `global.anthropic.claude-fable-5-2`. The new ID is the first step of the migration. Afterward, review history edits, model switches, computer use, the advisor tool, and your evals.